`HookMatcher` is a dataclass in the Python Agent SDK (`claude-agent-sdk`) that matches hooks to specific events or tools. Its `matcher` field holds a tool name or pattern, such as `"Bash"` or `"Write|Edit"`, and defaults to `None`. Its `hooks` field is the list of `HookCallback` functions to execute and defaults to an empty list.

```python
@dataclass
class HookMatcher:
    matcher: str | None = None
    hooks: list[HookCallback] = field(default_factory=list)
    timeout: float | None = None
    on_failure: Literal["continue", "block"] | None = None
```